`evaluated_permission` on an `agent.custom_tool_use` event in Claude Managed Agents (beta) tells your client whether to run a custom tool. `allow` means run it. `ask` means send a `user.tool_confirmation` first and run only on approval. Any other value means don't run it. Output goes back as `user.custom_tool_result`. In this Python code, `approved_by_user` and `call_tool` are your own functions.

```python
match event.evaluated_permission:
    case "allow":
        allowed = True
    case "ask":
        allowed = approved_by_user(event.name, event.input)
        client.beta.sessions.events.send(session_id, events=[{
            "type": "user.tool_confirmation",
            "tool_use_id": event.id,
            "result": "allow" if allowed else "deny",
        }])
    case _:
        allowed = False
if allowed:
    result = call_tool(event.name, event.input)
    client.beta.sessions.events.send(session_id, events=[{
        "type": "user.custom_tool_result",
        "custom_tool_use_id": event.id,
        "content": [{"type": "text", "text": result}],
    }])
```